**Writing the compliance tracker: the last step of initialise mode**

The entity-compliance skill belongs to the corporate-legal plugin in Anthropic's GitHub repository anthropics/claude-for-legal. It keeps one YAML file recording which corporate filings are due, when, and for which entity. In the final step of its initialise mode, the skill tells Claude to generate that file, holding all entities and their calculated filing requirements, at this path:

```
~/.claude/plugins/config/claude-for-legal/corporate-legal/entities/compliance-tracker.yaml
```

Each filing receives a starting status. Two tracker fields drive it: `last_filed`, the date of the most recent filing, and `formation_date`, the date the entity was formed. The four rules are:

- `current` when `last_filed` falls within the current filing period.
- `due_soon` when the filing is due within 90 days and the current period has no `last_filed`.
- `overdue` when the due date has passed and the current period has no `last_filed`.
- `unknown` when `formation_date` is missing or the state is not in the reference table.

Once the file is written, Claude is to display a summary. It counts entities, total jurisdictions and filings tracked, and then gives totals for the four statuses: current, due soon (next 90 days), overdue, and unknown. The unknown count carries a note to confirm with the registered agent. The summary closes by sending the user to the report command to see what is due:

```
/corporate-legal:entity-compliance --report
```

The skill treats its deadlines as reference only. They should be confirmed with the registered agent or the relevant Secretary of State before anyone relies on them for compliance.